**Getting alerted when a background session changes**

You can be told when a local Claude Code background session fails, completes, or begins waiting for your input, without watching its row. The alert arrives through your configured terminal notification channel. A scheduled session such as a `/loop` session stays quiet on finishing or failing and alerts you solely when input is required. The condition for any of these alerts is that agent view, opened with `claude agents` and in research preview, is currently open.